With budget season approaching, a chief technology officer at a mid-sized retailer needs a short list of where to put attention in 2026 as AI agents take on more of the code writing.

For organizations planning their 2026 priorities, Anthropic's 2026 Agentic Coding Trends Report names four areas that it says demand immediate attention:

1. Mastering multi-agent coordination, to handle complexity that single-agent systems cannot address.
2. Scaling human-agent oversight through AI-automated review systems that focus human attention where it matters most.
3. Extending agentic coding beyond engineering, to empower domain experts across departments.
4. Embedding security architecture as a part of agentic system design from the earliest stages.

Agentic coding here means development in which AI agents write the code and people orchestrate them. The CTO can use the four areas as headings and check which ones the retailer's plan already covers.